After the task list is decoded, the `start` skill in Anthropic's productivity plugin has Claude offer an optional comprehensive scan, described as taking longer but building much richer context about people, projects and terms. If the user accepts, Claude gathers data from the available MCP sources, meaning the connected tools:

- Chat: recent messages, channels, DMs
- Email: sent messages, recipients
- Documents: recent docs, collaborators
- Calendar: meetings, attendees